**Case study: the warm cache that nobody read**

Consider a support chat service on the Claude API using `claude-opus-5-6`. At worker boot it sends a pre-warm, meaning a `max_tokens: 0` request whose only job is to write the prompt cache. The call succeeds and reports tokens under `cache_creation_input_tokens`, yet the first user request still pays for a cold write. Two causes are worth examining.

**Cause 1: the settings drifted.** Production requests send adaptive thinking with high effort, but the boot script still carries a different effort value from an earlier configuration. Thinking and effort are both part of the rendered prompt, and the cache key comes from the exact rendered bytes. A mismatch can therefore leave the pre-warm's entry unused by real traffic. For adaptive thinking the repair is to send identical `thinking` and `effort` values in both places. Shared constants in the Python SDK code prevent the drift:

```python
THINKING = {"type": "adaptive"}
OUTPUT_CONFIG = {"effort": "high"}  # reuse both in real requests

client.messages.create(
    model="claude-opus-5-6",
    max_tokens=0,
    thinking=THINKING,
    output_config=OUTPUT_CONFIG,
    system=[{
        "type": "text",
        "text": SYSTEM_PROMPT,
        "cache_control": {"type": "ephemeral"},
    }],
    messages=[{"role": "user", "content": "warmup"}],
)
```

**Cause 2: the entry expired.** Workers boot 20 minutes before the support window opens. An entry written by a pre-warm obeys the same TTL (time to live) as any other, so the default cache needs a re-warm at least every 5 minutes across an idle gap. The alternative is the 1-hour TTL, `ttl: "1h"`, which allows less frequent re-warming. Once real requests arrive more often than every 5 minutes, they keep the entry warm themselves and an interval re-warm should not be added.